**Q: My chat UI streams summaries of the model's thinking so people can see something happening. Since I switched to Claude Opus 5.6, the panel stays empty and then fills in late. Did I break something?**

Probably not. Claude Opus 5.6 delivers each thinking summary only once the reasoning has finished, so an interface built on streamed summaries has nothing to display while the model reasons. This change applies when migrating from Claude Opus 5.5, 5, 4.8, 4.7, 4.6, 4.5 or 4.1, or from Claude Sonnet 5.5 or 5.

You have two fixes for the UI: indicate progress some other way, or swap the summaries for thinking titles, a beta feature. If your requests go through LiteLLM, or through any client that waits for text, raise its timeout as well.